One status script, copied into two agents at a crane-inspection firm, behaves differently. The script reads a session through the Claude API from inside the sandbox. The first agent uses the firm's own key without trouble. The second uses a subcontractor's key and is rejected.

Both agents run on Claude Managed Agents (beta) in cloud sandboxes with `limited` networking. There, some Claude API calls fail because another organization owns the key. Reading a session is an example: it is not affected with a key from the session's organization (the one running the session, with all its workspaces) and fails with another organization's key.

The developer must not replace the subcontractor's key with an API key or access token from the session's organization. The second agent's call should move out of the sandbox.